**Q: I left some subagents running in Claude Code and then connected from my phone. If I stop one there, I assume it only disappears from the phone's view?**

No, it really stops. With Remote Control, your phone or browser is a window into the Claude Code session running on your machine. As soon as a device connects, it shows any subagents and workflows that the session already has running in the background, including ones started before you connected.

Stopping one of them from the device makes Claude Code stop that task on your machine. Treat the stop action in the Claude app or at claude.ai/code as ending the actual work, and leave the task alone if you want it to finish.